**Launching a Zoom Contact Center channel from a campaign**

To open a Zoom Contact Center channel by way of a campaign, an integration uses the campaign API key to fetch campaigns and then selects a channel out of `translatedCampaignChannels`. It creates the channel item with this setting:

```
useCampaignMode=true
```

After that it launches the service UI, and on a channel switch it releases any channel services that conflict. The partner-built Zoom plugin for Claude names this sequence the Campaign Mode Pattern.